**The check a self-hosted Agent Proxy sends**

The self-hosted Agent Proxy for Claude Tag, in public beta, is a proxy you run in your own network to carry the outbound traffic of sessions in a self-hosted environment. Each time such a session makes an HTTP or HTTPS request, the proxy first sends Anthropic a check, which is a description of that request. Nothing is forwarded to the destination host until the check has been sent. Requests addressed to the Anthropic API itself are the exception: they can go through without a check of their own.